**Surely a paused deployment is completely inert, right? No sessions, no way to trigger it?**

That's a wider reading than pause deserves. For a Claude Managed Agents scheduled deployment (beta), which starts agent sessions on a cron schedule, pausing suppresses the scheduled triggers from that point on and nothing more. A session that an earlier deployment run started carries on with its work. The `run` endpoint also stays open, so this Python SDK sequence still creates a session:

```python
client.beta.deployments.pause(deployment.id)
run = client.beta.deployments.run(deployment.id)
```

If you see agent activity on a paused deployment, look for a session that began before the pause or for a manual run.